**Can two memory stores share a label?**

Two memory stores in the same Claude API workspace can have identical labels, because uniqueness is not required of them. A memory store is a container for agent memories, created through a beta endpoint, and each one has its own unique `id`. The label is meant for people to read. It must be between 1 and 255 characters long and free of control characters. The field that holds it is `name`.